# The life cycle of an OpenTelemetry destination in the Claude Console

With OpenTelemetry, the Claude API can emit a span for each model request and each tool use that it runs. A *destination* tells the API which OTLP endpoint receives those spans and how to authenticate with it. The **Delivery** column on the Console's OpenTelemetry settings page reports the state of each destination, and it can lag by up to a minute.

A destination for which the API hasn't attempted a delivery shows **No data**. After an attempt, the column reflects the latest result: **Healthy** if it succeeded, **Failing** if it failed. Hovering over **Failing** reveals the error.

**Disabled** means that the destination receives no spans, and hovering over it shows why. The API disables a destination in two cases: the endpoint sends a `3xx` redirect, or all deliveries fail for 24 hours. An admin can also click **Disable** on the destination's page, which opens with a click on the destination while the **Workspace** filter shows **All**. Spans for a disabled destination are dropped, and enabling it later doesn't bring them back.

The way out of **Disabled** starts with fixing the cause. The admin then opens the same page, confirms the fix with **Send test**, and clicks **Enable**. Export resumes within about a minute, although the column can keep showing **Failing** with the old error until the next delivery.

That page also handles edits, which an admin applies with **Save**, and removal, through **Delete** in the **More actions** menu. Deliveries stop within about a minute of a disable or a delete. The two actions differ in one count: an organization can have 10 destinations, and disabled ones are included in that total.